`inference.api`, `inference.list_models`, and `inference.model_id_prefix` belong to the `bedrock` provider alone on a self-hosted Claude Managed Agents server. Other inference settings have their own scope: `inference.model_fallback` is for `anthropic`, `inference.project_id` is for `vertex`, `inference.region` covers `bedrock` and `vertex`, and `inference.model_id_overrides` covers `bedrock`, `vertex`, and `foundry`. Which group applies follows from `inference.provider` (`CMA_INFERENCE__PROVIDER`), the setting that says where model calls are sent. Its default is `anthropic`, and its other values are `bedrock`, `vertex`, `foundry`, and `gateway`.